**How many API calls does GitHub Actions federation take, start to finish?**

*I'm scoping a ticket to set up workload identity federation for our Claude deploy workflow and want a checklist.*

Four Admin API calls under `client.beta.organization` (Python spelling), all made with an `org:admin` OAuth token:

1. `service_accounts.create` makes the identity that the workflow will act as.
2. `federation.issuers.create` registers GitHub Actions as a token issuer.
3. `federation.rules.create` ties them together, so it needs the issuer's ID and the service account's ID from steps 1 and 2.
4. `service_accounts.workspaces.add` puts the service account in the rule's workspace, which token exchange requires.

The count drops to three when the rule's workspace is the Default Workspace. The service account is already in that one, so skip step 4.